An IT lead at a regional credit union wants staff to stop bringing plugins of their own into the Claude desktop app. The company runs Claude Desktop on 3P, the app's third-party mode, and controls it through managed-configuration keys.

The key that fits is `userPluginUploadsEnabled`, a boolean shown as "Allow user-added plugins" and available since version 1.37937.0. It decides whether users can add their own plugins. With the value `false`, the app hides every option for adding a plugin and refuses uploads.

```json
{ "userPluginUploadsEnabled": false }
```

The lead should not treat this as a cleanup. Plugins that are already installed are neither removed nor blocked, and the same holds for plugins that someone places on disk outside the app.